**Q: Why bother with the MCP Inspector? I was going to hook my server straight into Claude and see what happens.**

Testing in the inspector first saves time. The MCP Inspector, which the Python MCP SDK provides through `mcp dev`, lets you catch issues early and confirm that your server's functionality works before you integrate it with Claude or another application. In the browser you can select a tool, enter inputs, run it and read the result in real time, with no full application involved. You can also run tools one after another to check that they cooperate. Start it with `mcp dev mcp_server.py` from your activated Python environment; the current version 2 needs Node.js 22.19 or later.